Hana builds websites for local clinics and gyms, and one of her login forms asks for a code sent by text message. A client who lets Claude work on the site asked her whether Claude would see that code when he takes over and types it in.

The answer depends on Hana's form. The client is using Claude's cloud browser, which runs on Anthropic's servers and is in beta, rolling out gradually on Pro, Max, and Ultra plans. Claude can see what a user enters after selecting "Take control." Anthropic tries to hide one-time codes, along with passwords, card numbers, and card security codes, but a one-time code can be hidden only if the website marks the field as a one-time code field. On an unmarked field the code can't be hidden. Since hiding depends on each site's construction, users shouldn't rely on it.